`unreadable`, the `sensitivity_labels.type` value for an upload that can hold a Microsoft Purview label Anthropic couldn't read, is not a marker for encryption in general. In the beta file checks of Claude Enterprise Inference hooks, an AI security server that denies this value still leaves some encrypted files unblocked. A PDF that opens with no password normally arrives in the file frame as `found`. An encrypted ZIP file normally arrives as `not_applicable`, the answer for file kinds whose labels Anthropic doesn't read.